**The authorization server behind our managed MCP server redirects its token requests to another address. Will updating Claude Desktop make it follow that redirect?**

No. In Claude Desktop on 3P, no version follows a redirect from a managed MCP server's authorization server on metadata and token requests, so an update won't change this behavior.

The redirect support added in Claude Desktop 20.10192.0 applies to the managed MCP server itself, meaning the connector that your organization deploys to users' devices. From that version, Claude Desktop follows an HTTP 307 or 308 redirect from that server when the only change is a slash at the end of the address. That exception doesn't extend to the authorization server's metadata and token requests.